The page at claude.ai/customize/plugins is where you enable plugins for your claude.ai account. In a Claude project, the cloud threads that Claude starts load the plugins enabled there. A project is one ongoing conversation in which Claude starts a thread for each task, and a cloud thread is one that runs as a cloud session, without the plugins installed only on your machine. Projects are in public beta on Pro, Max, Ultra, Team, and Enterprise plans.